**Q: I'm new to design prompting. Once Claude has a theme in mind, how does Anthropic's FRONTEND_AESTHETICS_GUIDE.md say to actually apply it?**

The `<use_interesting_themes>` block gives a three-point implementation approach. First, Claude selects a primary theme, and that theme defines the core color palette. Second, it applies the theme through backgrounds, borders, shadows and gradients. Third, it is told to "Commit to bold choices rather than safe, muted palettes." With Tokyo Night as the primary theme, for example, its colors would set the palette and then carry through those four kinds of styling. The guide is in the `prompts` folder of `anthropics/riv2025-long-horizon-coding-agent-demo`, an archived repository built for the AWS re:Invent 2025 demo.